**Go-live checklist for GitHub Actions federation (Admin API, Python)**

Run through these checks before a GitHub Actions workflow relies on workload identity federation (WIF), where a federation rule maps the issuer's tokens to a service account.

- **The setup script authenticates with OAuth.** Creating service accounts, issuers and rules takes an `org:admin` token from `ANTHROPIC_AUTH_TOKEN`. If `ANTHROPIC_API_KEY` is also set, the SDK uses the API key, which these endpoints reject.
- **GitHub Actions is registered as an issuer** with this URL and `jwks` setting:

```python
issuer = client.beta.organization.federation.issuers.create(
    name="github-actions",
    issuer_url="https://token.actions.githubusercontent.com",
    jwks={"type": "discovery"},
)
```

- **The rule's `match` uses `claims`.** `subject_prefix` is the wrong choice because the `sub` that GitHub writes comes in several formats.

```python
match={"audience": "https://api.anthropic.com",
       "claims": {"repository_id": "<repo-id>", "repository_owner_id": "<owner-id>",
                  "ref": "refs/heads/main", "event_name": "push"}}
```

- **Both IDs are in quotes.** `gh api repos/OWNER/REPO --jq '.id, .owner.id'` prints them, and they go in as strings like every claim value.
- **The workflow asks for the audience** `https://api.anthropic.com`, the same value as in the rule.
- **`"event_name": "push"` is still there.** Without it, other events on main could match, and outsiders can start some of those.
- **The main branch is protected.** The rule accepts any job that a push to main starts.
- **The service account is in the rule's workspace**, which token exchange requires. Here `sa` is the service account, and the call is unnecessary for the Default Workspace, where it already is:

```python
client.beta.organization.service_accounts.workspaces.add(
    sa.id, workspace_id="wrkspc_...", workspace_role="workspace_developer"
)
```